Claude Cowork can turn messy kickoff notes into a project plan, as shown in Anthropic's Claude Cowork product guide. The example prompt asks for milestones, a task breakdown under each milestone, owners taken from names in the notes, a rough timeline and a risks section. The output is two files: a readable markdown plan for people and a structured CSV for a tracker. The guide says Claude Cowork will flag anywhere the kickoff notes were ambiguous rather than inventing details.